Testing is the state in which every new Sign in with Claude OAuth app begins. Sign in with Claude is a beta service, and its apps are created in the Claude Console. While an app is in testing, sign-in works only for the app's test users, the Claude accounts listed for that app. The person who created the app doesn't need to be added, because the creator is a test user from the start. Everyone else, colleagues included, has to be put on the list before they can sign in.